**No SDK, just raw HTTP. What does the loop look like for fetching everything from a Claude API list endpoint?**

For endpoints that use `page` cursors, each response holds one page of items in a `data` array and a `next_page` field. Process `data`, then send the `next_page` value as the `page` query parameter of the following request. When `next_page` is `null`, there are no more results and you stop. The `limit` query parameter sets the maximum number of items per page. With the beta Sessions API, the sequence is:

```
GET /v1/sessions?limit=20
GET /v1/sessions?limit=20&page=<next_page value>
```

Some endpoints, including the Models API and the Message Batches API, use `after_id` and `before_id` instead, so confirm the scheme on the endpoint's reference page.